Three people contributed tool servers to Amara's data-team plugin for Claude Code, each in a different format: a JSON config file, a packaged bundle on disk, and a bundle hosted on the web. She assumed she would have to convert them all into one style.

No conversion is needed. The `mcpServers` key in the plugin manifest, `.claude-plugin/plugin.json`, declares MCP (Model Context Protocol) servers and accepts a `.json` file path, an MCP bundle path, an MCP bundle URL, an inline map of server configs keyed by name, or an array mixing these shapes. A `.json` file is read as an `mcpServers` map.

```json
{
  "mcpServers": [
    "./mcp/servers.json",
    "./bundle.mcpb",
    "https://example.com/server.mcpb"
  ]
}
```

Local paths start with `./` and are relative to the plugin root. Bundle paths and URLs must end in `.mcpb` or `.dxt`.